**Q: Reopened an old session in Claude Code and got `Resumed from a summary to save usage`. What does that mean, and can I prevent it?**

The message means Claude Code compacted the session you resumed, so it continues from a summary of the earlier conversation. You can prevent it with the `idleCompaction` setting, which covers two behaviors: idle compaction (summarizing a long conversation you've stepped away from) and the automatic summary on resume. Setting it to `false` in settings.json turns off both:

```json
{
  "idleCompaction": false
}
```

The default is `true`. The key requires Claude Code v2.1.290 or later, and earlier versions ignore it.